Hana leads the warehouse software team at a grocery distributor and is writing up how the company's agent should reorder stock. Her first draft runs to forty steps, including "read the user's message" and "be polite." She wonders what actually belongs in it.

Anthropic's single agent loop kit answers this in its skill template, `skill/templates/skill-template.md`. A skill is a set of instructions the main agent loads on demand. Under the title, the body opens with one or two sentences on what a good result looks like. The "How to do it" section follows, and it holds only the steps that are not obvious, in order, each with the reason behind it. It names the tools to use. The template says: "Leave out anything the model would do without being told."

Hana cuts the generic steps, writes a two-sentence picture of a good reorder, and adds a reason and a tool name to the steps that remain.